**`client.beta.messages.tool_runner(...).until_done()` (Anthropic Python SDK)**

This beta-namespace call runs a Claude tool-use loop from start to finish. The `tools` argument lists the functions themselves, each decorated with `@beta_tool`, which makes a Python function a runnable tool. `.until_done()` carries the loop to completion and returns the final message. The reply text comes from the blocks of `final_message.content` whose `type` is `"text"`. Here `create_calendar_event` and `list_calendar_events` are two such decorated functions.

```python
final_message = client.beta.messages.tool_runner(
    model="claude-opus-5-6",
    max_tokens=1024,
    tools=[create_calendar_event, list_calendar_events],
    messages=[
        {
            "role": "user",
            "content": "Check what I have on Monday, March 30, 2026, then schedule a one-hour planning session that day that avoids any conflicts.",
        }
    ],
).until_done()

for block in final_message.content:
    if block.type == "text":
        print(block.text)
```